An analytics assistant on the Claude API answers sales questions by calling tools. Its test harness expects a schema lookup, then a query, then a summary, in exactly that order. One run reaches the correct revenue figure from real query results by another sequence and scores zero.

That grader, the function that scores each output, is rewarding a particular route. An eval grader should grade outcomes and leave the path open. Requiring an exact tool-call sequence, a specific phrasing or a particular intermediate step fails a model that solved the task in a different valid way.

The rewritten check asks two things: is the answer correct, and is it appropriately grounded? For this assistant, that means the revenue figure is right and supported by the data it retrieved. The trajectory, the series of steps taken along the way, is not dictated.